**A tool ran after the server had closed its call**

Suppose you interrupt an agent, the server ends its script and closes the open calls, and one of those calls runs later anyway. Claude Managed Agents with async tools (beta header `managed-agents-2026-04-01`) allows this outcome when the session uses a self-hosted sandbox. There, a worker may execute a call despite the close, for instance the next time it claims the session. A developer who needs an action blocked in a self-hosted sandbox can't depend on the closed call to block it.